`BetaFallbacksParam::Default`, passed to `.fallbacks(...)`, requests server-side refusal fallbacks (beta), so the Claude API hands a refused request to a fallback model. It is the Rust SDK's route for handling refusals, because that SDK (itself in beta) ships no refusal fallback middleware. Where a platform lacks server-side fallbacks, the application retries on the fallback model itself.

```rust
use anthropic::types::beta::messages::{BetaFallbacksParam, BetaMessageParam, MessageCreateParams};

let params = MessageCreateParams::new("claude-opus-5-6", [BetaMessageParam::user("Hello")], 16000)
    .add_beta("server-side-fallback-2026-07-01")
    .fallbacks(BetaFallbacksParam::Default);
let message = client.beta().messages().create(params).await?;
```